A secrets manager is where a Claude Developer API key should be stored, and rotation on a schedule is the companion habit. Two further controls apply if the key leaks anyway. Key expiration, which you set when creating the key, limits how long it stays usable. IP allowlisting limits where it works; this feature is in beta and has to be turned on.